Before his team adopts a new tool, a revenue operations analyst has to write down what it contains and which outside service it connects to. The tool under review this week is the Endgame plugin in the Claude marketplace.

Its listing answers both questions under "What's included." The plugin has an Endgame connector, which connects to app.endgame.io, and seven skills:

- `account-brief`
- `call-review`
- `customer-evidence`
- `meeting-follow-up`
- `meeting-prep`
- `pipeline-review`
- `stakeholder-map`

Each skill's entry says what the skill produces and which kinds of user requests it is meant for. The `stakeholder-map` entry, for example, covers questions about who is involved and who to engage. The analyst records app.endgame.io as the connected service and copies the seven skill names into his review.